**Q: Half our app imports `httpx` and shares transports and exception types with the Anthropic client. Is there a way onto Python SDK v1 without rewriting every import? And can I put the fix in our internal library?**

Call `httpx2.alias_httpx()` once at start-up. Version 1 of the Anthropic Python SDK uses `httpx2`, and this function makes `import httpx` resolve to `httpx2` and `import httpcore` resolve to `httpcore2` for the whole process. It suits teams that would rather not edit imports, or whose other code must share clients, transports or exception types with the SDK.

Two limits apply. It has to run before anything imports `httpx`, or it raises a `RuntimeError`. It is also meant for applications only: a library should never call it on behalf of its users, so put it in your application's entry point, not the internal library.